Searches of a museum's collection database wait in a slow job queue. The developer notices the same search being requested twice, several minutes apart, and suspects a bug in her loop.

What she sees is a time limit in programmatic tool calling, where Claude's code in a code execution container (`code_execution_20260120` or later) pauses for your tool's answer. When no result arrives within about 4 minutes, the waiting call raises a `TimeoutError` inside that code. The model, `claude-opus-5-6` here, gets the message through `stderr` and typically retries, which explains the duplicate:

```json
{
  "type": "code_execution_tool_result",
  "tool_use_id": "srvtoolu_abc123",
  "content": {
    "type": "code_execution_result",
    "stdout": "",
    "stderr": "TimeoutError: Calling tool ['query_database'] timed out (no response after 270s).",
    "return_code": 0,
    "content": []
  }
}
```

In this example `return_code` is 0, so `stderr` is the field to inspect. Putting a timeout on her own tool, or splitting the search into smaller pieces, helps avoid the limit.